A new chat with no project still needs to find which suppliers were asked to bid, the send dates the buyer reported, the responses, the chases and the final decision. Step 10 of the supplier-quote-request skill in Claude for Manufacturing meets that need by storing the history on the Open work page. Since it counts as the buyer's working record, not plant configuration, it is written without a gate and, like the `## Dashboards` line, bypasses `onboarding`'s two-turn approval. The place it is stored is the block headed `## Sourcing events`.